Keeping a plugin's listing current in Anthropic's directory uses the developer's normal GitHub release process. Before each release, raise `version` in `plugin.json` if the file sets that field. The remaining step depends on what the submission follows. A submission that follows a tag gets a new version when the tag is changed on the plugin's **Settings** tab at claude.ai/directory/manage. One that follows a branch needs a merge, which the directory finds and checks because that branch is the plugin's tracked branch.